**For the promptable test, who is considered the author of the instructions: us or the user?**

Ask whether end customers (the people using your product) can tell Claude what to do in their own words. If they can type their own requests, the instructions are open-ended, and a system prompt that your product adds on top doesn't change that.

Instructions are limited when you alone write them and end customers only click a button, pick an option, or supply content.

This is one of two questions used to classify an offering for Enterprise Frontier Safeguards (EFS) or, on certain models, zero data retention (ZDR). The other asks whether output is open-ended. An offering is promptable when both answers are yes, and a "no" counts only if your product enforces it.